**Telling a self-hosted server which identity provider to trust**

To accept tokens whose `iss` claim is `https://login.example.com/oauth2/default`, a self-hosted Claude Managed Agents server needs that exact value as `issuer_url`, plus a `name` such as `okta`, an `audiences` list, and `roles`. These four fields form one YAML entry under `auth.issuers` in the settings file, and a server restart follows the edit. Check the provider type first. Where customers share an issuer URL, as with GitHub Actions or Google, outsiders can get tokens for your audience, so mappings like `cma-admins` to `admin` or `"eng-*"` to `developer` are unsafe.